Developers who work in GitHub or in popular IDEs such as VS Code and JetBrains have integrations that connect those environments to Claude Code, the tool Anthropic built for writing, debugging and shipping code. Beyond the integrations, Claude Code can be used from the terminal, through a desktop app, in a web interface or with a mobile app.